Because an AWS account's STS issuer URL publishes a JWKS (JSON Web Key Set) endpoint publicly, discovery is the mode to choose when registering that URL with Anthropic for Workload Identity Federation (WIF) on the Claude API. The account's own URL goes in `issuer_url`, and `jwks.type` is set to `discovery`:

```json
{"name": "aws-sts", "issuer_url": "https://<uuid>.tokens.sts.global.api.aws", "jwks": {"type": "discovery"}}
```

This object defines the federation issuer, here named `aws-sts`.